Reviewing a memo on a proposed bakery chain name, a supervising attorney cannot tell at first whether her junior's tool looked anything up or only reasoned about the name. With `/ip-legal:clearance`, from the ip-legal plugin in Anthropic's claude-for-legal repository, the memo says so directly. If no search was run, the Similar marks check states in bold: "No database search was run." It goes on to say that the triage did not hit TESS, Solve Intelligence, Descrybe, CourtListener, state registries, Madrid/WIPO, or any common law or unregistered-mark sources. It then says that a knockout or full search across those databases is required before any conclusion about availability. This happens when no search tool is connected, in which case the skill proceeds with the likelihood-of-confusion factor analysis only and discloses the gap in its output.